Handling invites for new colleagues, keeping track of an organization's members, and looking after its keys are all organization management tasks on Claude Platform. One engineer might do this work from SDK code while another prefers the CLI, and both routes are supported. Either way, the API being used is the Admin API.